**Questions and answers on the Bitmovin connector's Player and Observability tools**

*Where is the connector listed, and what does it connect?*
It appears in the Claude marketplace at claude.com/marketplace/plugins/bitmovin-connector. It links the Bitmovin platform with Claude, giving one place to access player, observability, encoding, ads and more.

*Which tools have licenses in their names?*
Four do, across two groups. Player contributes `player_get_license`, `player_list_licenses` and `player_list_license_domains`. Observability contributes `observability_peekAllLicenses`.

*What are the other Player tools?*
Besides the three license tools, the Player group has `player_describe_player_config`, `player_validate_player_config` and `player_render_stream`, for six in total.

*Can video be watched in the conversation itself?*
Bitmovin's listing says so. With MCP Apps, the connector streams DASH or HLS playback directly in the chat, and it also shows QoE (quality of experience) and ad metrics in interactive charts.

*Which Observability tools refer to impressions?*
There are three: `observability_fetchImpressions`, `observability_getImpressionOverview` and `observability_analyzeImpression`. Only the fetch tool uses the plural form.

*How many query tools does Observability have?*
Three are listed, namely `observability_query`, `observability_queryTotal` and `observability_queryGroupBy`.

*Are there tools for metrics and filters?*
Each has a pair. Metrics are covered by `observability_getAvailableMetrics` and `observability_searchMetrics`, and filters by `observability_getAvailableFilters` and `observability_searchFilters`.